**The `Couldn't start Claude Code on <host>` card when resuming**

`Couldn't start Claude Code on <host>` is a card title in Claude Desktop SSH remote sessions. After a user picks a saved session with `/resume`, a failure at the first message can appear on this card, where `<host>` stands for the remote host. The same situation can also produce a card titled `Something went wrong`. For that title, the user should try again, which brings up the reason for the failure.